"How does Claude get inside a Word file, and how does it turn the pieces back into something I can open?" a freelance technical writer asks after receiving an edited manual. The docx skill, an example skill (custom instructions for Claude) in Anthropic's November 2025 article on how to create Skills, uses two scripts. A .docx file is essentially a ZIP archive containing XML files and other resources, so the first script unpacks it into a directory where the XML can be read or edited:

```bash
python ooxml/scripts/unpack.py <office_file> <output_directory>
```

The second script converts the directory back into a .docx, taking the input directory first and the Word file second:

```bash
python ooxml/scripts/pack.py <input_directory> <office_file>
```

In the skill's redlining workflow, the concrete example is `python ooxml/scripts/pack.py unpacked reviewed-document.docx`.